**A deposition archive I want summarized comes to about 320K tokens. Someone on our team says Claude models all stop at 200K. True?**

That figure applies to one current model only. Claude Haiku 4.5 (`claude-haiku-4-5`) has a 200K context window, the limit on how many tokens a prompt can hold, so your 320K-token archive will not fit there.

The remaining 17 current Claude models each have a 1M-token context window, five times the size. That group covers every current Fable, Opus and Sonnet model plus Claude Haiku 5.5 (`claude-haiku-5-5`). Three of the 17 are the Claude Mythos models, which are limited to verified organizations, so leave them out unless your organization is verified.